For a language school's worksheet manager, a developer is adding an "available until" column. Some worksheets were uploaded to Anthropic with a time limit, yet the responses describing them contain no date at all, so she has started tracking deadlines in a spreadsheet.

The Files API in the Claude API already reports this through `expires_at`, an RFC 3339 timestamp on the file object. Her requests still carry `anthropic-beta: files-api-2025-04-14`, and requests with that header never receive the field. Once the header is removed, `expires_at` is always present on file objects. A timestamp fills the new column, and `null` means the worksheet has no expiration, which the app can show as "no end date". Removing the header also changes list responses to `{ data, next_page }`, so her paging code needs updating alongside.